A museum's ticket-kiosk team set up its Claude Enterprise MCP tunnel early and still runs a release older than 3.0.0. A developer tidying up wants to identify which certificate the install depends on, and a colleague has sent her a shell command from a newer setup.

That command isn't for her release. The commands that print the fingerprint of a tunnel's certificate authority (CA) are for release 3.0.0 or later. On an earlier release, she asks her Anthropic account team for the CA fingerprint, and she revokes no certificate until she has it.

Waiting protects the kiosks' lookups. When a CA is revoked, requests fail immediately on any install that still uses it, until an Owner adds it again or it is replaced. The fingerprint shows which CA under **Certificates** on the tunnel's page belongs to her install, so she knows which one to keep.